**Q: I left `workflows` out of my `multiagent_20261001` block in Claude Managed Agents, so dynamic workflows are off, right?**

They're on. With the `multiagent_20261001` type (beta), dynamic workflows stay active unless `workflows` is explicitly `{"type": "disabled"}`, and omitting the member doesn't disable them. A workflow run handles work with many pieces, such as reviewing hundreds of documents, better than a roster of subagents does.

The recommended setup is to state the choice: write `"workflows": {"type": "enabled"}` and add a line to the coordinator's `system` prompt that says when to start a run, for example "For a change across many files, start a workflow run that reviews them in parallel." Also give the session a budget. Send `"workflows": {"type": "disabled"}` if you don't want workflows or need to keep the agent's cost down.